**Channels and proactivity in Claude Tag**

Claude Tag places Claude in a team's channels, where people address it by writing @Claude. Claude's knowledge in any one channel is drawn from that channel: the message history, the instructions and memory saved there, and the tools connected to it. A channel devoted to a single kind of work, equipped with tools suited to that work, gives Claude the material to learn the job well, and Claude becomes a specialist for that channel.

An @-mention is not the only way a reply can start. Claude reads the channel continuously, so it can notice when a message poses a question it is able to answer or describes a task it could take on. Proactivity controls allow it to respond to such messages even though nobody tagged it. Turning on automatic replies does not make Claude answer everything. It considers each message in turn and decides whether to jump in.

These two ideas depend on each other. Untagged replies are useful because of the channel's focus: when a channel is about one job, Claude can distinguish the messages that belong to its work from the ones it should leave alone.

How far Claude goes is up to the people in the channel, and there are two broad ways to set it:

- **A defined job.** The team gives Claude a role in the channel that states which messages to pick up.
- **An open invitation.** The team tells Claude to chime in whenever it has something useful.